Rosa runs trust and safety for an online ticket shop. She suspects that automated scripts are hitting the site and that some customer accounts have been hijacked, and she wants to look into both from the assistant she already works in, Claude.

Her company uses Fingerprint, so the fit is the Fingerprint connector listed in the Claude marketplace. The connector is the Fingerprint MCP Server, and it links Claude directly to Fingerprint's device intelligence platform, whose purpose is fraud prevention. Once it is added to Claude, Rosa can do two kinds of work: query identification events, and manage her Fingerprint workspace. The listing names what that work is meant to detect, namely bots, account takeovers and suspicious activity, which covers both of her worries.